Mei is in the middle of a delicate database migration. An agent keeps pushing fixes to her GitHub pull request, and she wants to handle this branch by hand. She is also thinking about dialing back the automation on her future work.

The agent is PR Steward, which is in public beta on Claude's Team and Enterprise plans, and it has separate controls for her two goals. To stop it on this one pull request, Mei can remove the `claude-pr-steward-watching` label, or she can leave this comment:

```
@claude stop
```

Pull requests that she opens later are controlled elsewhere. To turn off or limit PR Steward on those, she goes to **PR Steward** in **Settings > Code** on claude.ai, at https://claude.ai/settings/claude-code#pr-steward. The label and the comment cover a single pull request, while the setting covers her later ones.